A web developer has a helper agent that hunts for broken links across a large site. It causes two annoyances: everything else waits while it works, and it sometimes keeps going far longer than she wants.

Two optional fields of `AgentDefinition`, the TypeScript Agent SDK type that configures a programmatically defined subagent, deal with these. The boolean `background` runs the agent as a non-blocking background task when it is invoked. The number `maxTurns` sets the maximum count of agentic turns before the agent stops, where a turn is an API round-trip.

```typescript
const linkChecker: AgentDefinition = {
  description: "Use to find broken links in the site",
  prompt: "You find and report broken links.",
  background: true,
  maxTurns: 20
};
```

With these settings, the link checker runs without blocking and stops after at most 20 API round-trips. The value 20 is her own choice.